Four messages (user, assistant, user, assistant) go to the Claude API to be summarized. The request after that contains none of them. It opens with the summary and continues with the third user message, and Claude gets the summary where the four originals had been. The item that leads the `messages` array in their place is the signed `compaction` block from on-demand compaction, a beta requiring the `compact-2026-09-04` header.